**Doesn't the wildcard in `com.anthropic.sdk.csharp*` pick up my spans too?**

*My thinking: my `"MyService"` activities wrap the Claude calls, so subscribing to Anthropic's source should bring the whole trace along.*

That name subscribes the tracer provider to the spans of the Anthropic C# SDK. The spans that you start from `new ActivitySource("MyService")` come from a source of your own, and that name needs its own `AddSource` on the OpenTelemetry tracer provider:

```csharp
using var tracerProvider = Sdk.CreateTracerProviderBuilder()
    .AddSource("com.anthropic.sdk.csharp*")
    .AddSource("MyService")
    .AddConsoleExporter()
    .Build();
```

Use the same string that you gave the `ActivitySource` constructor. With both names added and the SDK called inside your activity, your span contains the SDK span, which in turn contains the Claude API span.